`BetaMessageBatchGetParams`, `BetaMessageBatchResultsParams` and `BetaMessageBatchSucceededResult` are the Claude Go SDK types for following up on a beta Message Batch, a set of asynchronous Messages API requests sent through `client.Beta.Messages.Batches`. The first stands in for `MessageBatchGetParams` during polling. The second takes over from `MessageBatchResultsParams` when results are fetched. The third replaces `MessageBatchSucceededResult` as the type of a successful result.

```go
batch, err = client.Beta.Messages.Batches.Get(ctx, batch.ID, anthropic.BetaMessageBatchGetParams{})
```